Taking a Claude Code plugin from concept to distribution takes eight phases in Anthropic's plugin-dev toolkit. Purpose and requirements come first (Discovery), then a decision on skills, commands, agents, hooks and Model Context Protocol use (Component Planning). Each component is specified and ambiguities resolved (Detailed Design), directories and the manifest are set up (Structure Creation), and AI-assisted agents help create the components (Component Implementation). Next, plugin-validator and component-specific checks run (Validation), the plugin is verified in Claude Code (Testing), and the README is finalized for distribution (Documentation). The command for this sequence is `/plugin-dev:create-plugin`.